**Showing your own camera in a custom Zoom Video SDK layout**

Displaying the local user's picture takes two calls in the custom video guide of the partner-built Zoom plugin for Claude: one starts the camera and a second draws it into an element. The local user's ID comes from `client.getSessionInfo().userId`, and the example uses a size of 1280 by 720, no offset (0, 0) and quality 3 on a scale of 1 to 4.

```javascript
const stream = client.getMediaStream();
await stream.startVideo();
await stream.renderVideo(
  document.querySelector('#my-video'),
  client.getSessionInfo().userId,
  1280, 720, 0, 0, 3
);
```

The drawing call is `stream.renderVideo`, whose arguments run element, user ID, width, height, x, y, quality.